**A conversation about a score that dropped overnight**

Two engineers maintain an eval for an agent built on the Claude API. The pass rate fell between two runs, and no code had changed.

**Priya:** I was about to re-run the failing cases to see what happened.

**Tomas:** Open the trajectories first, the saved per-case records of each trial. They let us trace a surprising score to a fact about the model or to a bug in the eval with no re-run. The full report viewer renders them in the Transcripts tab, and in the lite version each per-case row links to them.

**Priya:** The transcripts read normally. The answers are just weaker.

**Tomas:** Do we know which model served them?

**Priya:** The one in our config, I assume.

**Tomas:** The config says what we asked for. What answered is in the `model` field of the response. A provider fallback or a capacity reroute can swap the model, and the substitution may not surface anywhere else. A score served by the wrong model measures nothing.

**Priya:** So we check it when the run starts?

**Tomas:** Read it on a smoke case, a single trial request, and then assert it on every call. A mismatch should fail that attempt loudly.

**Priya:** We request an alias, though, so the strings may not be equal.

**Tomas:** Documented alias-to-snapshot resolution is the one difference we accept. Everything beyond that is a mismatch.

**Priya:** Is there an independent way to confirm it?

**Tomas:** Where the provider exposes usage or billing records, we cross-check our aggregate against them once. That gives us a second safeguard behind the assertion.